**How five API settings are labeled on a channel's page**

`enabled`, a boolean in the Claude Tag API (beta, Claude Enterprise only), shows on a channel's page under Organization settings > Claude Tag in claude.ai as **Enable Claude Tag in this channel**. On the same page, `reply_mode` is **How Claude participates** and `guest_policy` is **How should Claude work in channels with guests**. The labels for `model` and `environment_id` are shorter: **Model** and **Environment**.